The `AWS::CloudFormation::Interface` metadata in the Enterprise Frontier Safeguards (EFS) storage template for Amazon S3 sorts the template's six parameters into three labeled groups:

- "Values you are given": `OrganizationId`, `UserProfileId`, `RoleDigest`
- "Your choices": `BucketName`
- "Values with a default": `TranscriptsExpiryDays` ("28") and `ReviewExpiryDays` ("2555")

To give `ReviewExpiryDays` a number other than its default, add `ReviewExpiryDays=<days>` to the `--parameter-overrides` part of the `aws cloudformation deploy` command.